**Building a slide that splits our Claude API latency gain into slices, one per kept change. The slices don't fill the whole. Did we measure wrong?**

Probably not. In a measured latency search, a change's share is how the result's seconds, quality and cost per task shift when that single change is removed and all the others stay on. Latency changes interact, so shares measured this way are under no obligation to total the result's gain over the baseline (the setup you started with). Present the overall gain from the final re-run as one figure and list the shares separately, each as the effect of taking that change away alone.